**Operations memo: running Claude Code background sessions across upgrades**

This memo is for machines where Claude Code background sessions stay up while versions change. Those sessions appear in agent view, the research-preview screen opened with `claude agents`. The supervisor is the background service that starts and restarts their processes.

**Mixed versions.** Two files matter here: `state.json`, which holds session fields, and `roster.json`, which holds the session list. The `state.json` fix came first, in v2.1.195, when older versions stopped discarding fields from newer sessions and stopped hiding those sessions from `claude agents`. In v2.1.200, an older version rewriting `roster.json` likewise preserved fields that a newer version had written. As a result, the newer version's sessions kept taking input after the supervisor restarted.

**Gateways and credentials.** Version 2.1.174 stopped background sessions from inheriting gateway endpoint variables, `ANTHROPIC_BASE_URL` among them, from the supervisor's launch shell. Pre-warmed workers received a fresh credential snapshot from the supervisor, which ended spurious `Could not resolve authentication method` errors. A later change concerned a different shell. In v2.1.203, a gateway `ANTHROPIC_BASE_URL` exported in the dispatching shell reached sessions dispatched from it into that same directory, provided the supervisor shared that gateway environment.

**Hung sessions.** Open the session. From v2.1.200 that action had the supervisor restart the process, and the session picked up its interrupted response where it had stopped.

**Exiting with work in flight.** Version 2.1.198 added `Move to background and exit` to the `Background work is running` dialog. Background subagents joined the exit handoff in that release, resuming from their transcripts at the next wake instead of showing as failed.